**Onboarding letter: what our Claude API router may and may not change**

Welcome to the routing team. Before you touch the router, you need to know how preserved thinking treats a change of model.

Each `thinking` block that Claude returns has a `signature` recording the producing model and the conversation before the block. On replay, the Claude API runs a model check (can the current model read blocks from the producer?) and then a prefix check (is the earlier conversation unchanged?).

Our router picks a model ID per turn and falls back during outages. Whenever it downgrades, takes a cheaper route or falls back to a model that cannot read the earlier thinking, the model check yields `model_binding_mismatch`. This result carries no `pattern` and no header, and the unreadable block is dropped instead of rejected.

New engineers often try to repair this by rewriting the history. Nothing in the history caused it, so leave the history alone. Every model receives the same `messages`. The one exception is a model that rejects `role: "system"` messages, which gets the list without them:

```python
def messages_for(messages, rejects_system_messages):
    if rejects_system_messages:
        return [m for m in messages if m["role"] != "system"]
    return messages
```

Two more rules apply on a switch. Wherever one model prefix-checks another model's thinking blocks, send both the same `system` and the same `tools`. Never strip thinking blocks because the model changed.

What remains is a product choice with two answers. We can pin a conversation to the model that produced its thinking, or we can let the older model take turns without the newer model's reasoning. In reports, we label the second outcome as reasoning lost by routing.